The version header, `anthropic-version`, is mandatory on each raw HTTP request that curl sends to Anthropic's Admin API, the interface for managing members, workspaces, API keys and the rest of an organization. It travels alongside the credential header, and `2026-10-21` is one example of its value. This call retrieves organization info using an `org:admin` OAuth token that was exported earlier:

```bash
curl https://api.anthropic.com/v1/organizations/me \
  -H "authorization: Bearer $ANTHROPIC_AUTH_TOKEN" \
  -H "anthropic-version: 2026-10-21"
```